Omar, a research assistant, added his newly built weather tool to Claude for Desktop's settings file and pressed save while the app was still open. He switched back to the window and saw no change. He also installed the app months ago and hasn't touched it since.

Testing an MCP server (a Model Context Protocol program that supplies tools) with Claude for Desktop involves two steps he skipped. The first is updating: anyone who already has Claude for Desktop should make sure it is on the latest version, which can be installed from https://claude.ai/download. The second is restarting, which has to follow saving `claude_desktop_config.json`, the file whose `mcpServers` key lists the servers.

Omar therefore updates the app, confirms his entry is saved, and restarts Claude for Desktop. The MCP UI elements show up only if at least one server is properly configured, so if they are still missing he should recheck the entry.